**Q: We're on Claude Team, so I assume self-hosted environments for Claude Code are already switched on for us?**

Not by default. As of Anthropic's August 6, 2026 announcement, self-hosted environments, which let an organization run Claude Code sessions on its own infrastructure, were available in public beta to organizations on Claude Team and Enterprise plans. Your plan qualifies, but the feature is off by default. One exclusion also applies: self-hosted environments are not available for organizations using ZDR. Anthropic accepts feedback on the feature via GitHub or through an organization's Anthropic account team.